**Approved user profile: a prerequisite for customer-held EFS storage**

An approved user profile is a prerequisite for setting up a customer's own bucket with Enterprise Frontier Safeguards (EFS) on Claude Platform. It has two parts, each handled by a different party. Your organization must already have onboarded the customer, and Anthropic must have approved that customer's user profile. Onboarding without the approval doesn't meet the prerequisite, so confirm both before you begin the bucket setup.